**I'm new to Evidence.dev and was thinking of giving my AI coding agent the Evidence Skills by Devkind plugin. A coworker told me it handles maps and the command line too, beyond just charts. Is that right?**

Your coworker is correct. Devkind's listing in the Claude marketplace names six areas of Evidence.dev that the plugin's Agent Skills cover: charts, inputs, maps, data sources, the CLI (command-line interface) and custom components. Maps and the CLI are both on that list alongside charts, and the remaining three topics are inputs, data sources and custom components.

Keep in mind that Devkind, the plugin's maker, describes these Agent Skills for Evidence.dev as unofficial. They are meant for AI coding agents, which matches the use you have in mind.